**We just set up Claude Enterprise through AWS Marketplace. I can reduce our org-wide spending cap but can't increase it. Is that broken?**

That behavior is expected for some new organizations. On a Claude Enterprise plan billed through AWS Marketplace, a new organization may not be able to raise or remove the organization spend limit yet, even though lowering it still works. The organization spend limit is the maximum spend for all usage across your organization, and usage stops once it is reached. To ask for a higher limit, contact support: select your name, then "Help," then "Get help."